# Troubleshooting: nothing from my Claude Code mod appears

**Symptom.** A mod, meaning plugin code that Claude Code loads as a hooks module, adds no command, no drawing and no change in behavior. Find the case that matches yours.

**No installed plugin loads at all.** Claude Code was started with `--safe-mode`. Start it again without the flag.

**No mod loads, and this is your first time in the directory.** The directory's trust prompt is still unanswered. Run `claude` there to start an interactive session, and accept the trust prompt it opens with.

**The debug log contains `mods are limited to your organization's by policy (allowManagedModsOnly)`.** Your organization allows only its own mods, and the built-in guard refused yours. Start with `claude --debug` to get the log. In a session that hot-reloads a plugin directory, the transcript shows the message too.

**`claude plugin validate` passes, yet its output has no `hooks` line.** The file `hooks/hooks.json` lacks a `modules` key or spells it wrong. Add `"modules": ["./register.js"]`.

**Claude wrote the mod in an interactive session, and Claude Code no longer asks about hot reloading.** Hot reloading stays off once that question has ended three times with no answer picked. One way this happens is through `askUserQuestionTimeout`: the question uses the same dialog as `AskUserQuestion`, so it ends when the time you set runs out. Dismissing the question yourself doesn't add to the count. To run the mod anyway, copy its directory out of the mods folder and start a new session from your shell with `--plugin-dir`:

```bash
claude --plugin-dir ~/mods/git-branch
```